**Decision guide: which Deepline skill fits the request?**

The Deepline plugin in the Claude marketplace lists skills that include `account-signals`, `build-tam`, `build-view`, `clay-to-deepline`, `deepline-ads-audiences` and `deepline-analytics`. Three of these produce information about companies or about a business, and the starting point of the request separates them.

**If the companies are already chosen, use `account-signals`.** This skill works across a watchlist of companies and tracks account signals, meaning developments at those companies. Deepline lists it for hiring trends, funding rounds, company news and industry trends, and also for a daily Slack digest.

**If the companies still have to be found, use `build-tam`.** TAM stands for Total Addressable Market, and the skill builds a list of it in three stages. It sizes the audience first. It then sources companies from ICP (ideal customer profile) filters. Last, it finds contacts at those companies at scale.

**If the request is a question about business numbers, use `deepline-analytics`.** Its listed topics are business analytics, RevOps (revenue operations), GTM (go-to-market) metrics, pipeline, revenue, funnel, customers and the warehouse. The phrase 'query Snowflake' is one of its triggers.

| Starting point | Skill |
|---|---|
| A watchlist of companies | `account-signals` |
| ICP filters | `build-tam` |
| A pipeline, revenue, funnel or warehouse question | `deepline-analytics` |